**Q: During an on-call shift I often need to know who owns a service and how to reach them. Does the Datadog API expose that anywhere?**

It does, through Service Catalog definitions, which hold a service's owner, team, links and contacts. The datadog-api skill in Anthropic's claude-tag-plugins repository lists the endpoint among the APM / Traces calls:

```
GET/POST /api/v2/services/definitions
```

Use `GET` on that path to read definitions and `POST` to write them. The endpoint takes one documented parameter, `schema_version`. A `POST` carries a body, so include the `Content-Type: application/json` header, as on any Datadog request with a body.